# Worked example: opening a repository that enables a Claude Code plugin

Priya clones her team's repository, starts Claude Code by running `claude` in the project folder, and types `/plugin`, the in-session command that opens the plugin panel. The **Errors** tab has one line for her:

```text
Plugin "formatter" is on in project settings but isn't installed here
```

Its guidance tells her to run `claude plugin install formatter@my-marketplace --scope project` to install it for this project.

Nothing is broken. The repository's `.claude/settings.json` switches `formatter` on for everyone who opens the project, and that file has no power to install it. Because `formatter` comes from an external source (a GitHub repository here, and an npm package would behave the same way), Claude Code won't download it before Priya installs it herself. Had her organization pre-installed the plugin, it would have used managed settings to do so.

She runs the suggested command in her shell:

```shell
claude plugin install formatter@my-marketplace --scope project
```

Back in her Claude Code session, she reloads:

```text
/reload-plugins
```

The **Errors** entry is gone, and `formatter` now appears under **Installed**.

A week later Priya decides she doesn't want the plugin active on her laptop. Her first idea is to set it to `false` in `~/.claude/settings.json`, but project settings override user settings, so the plugin would keep loading. She sets the plugin's id to `false` in `.claude/settings.local.json` instead. That file takes precedence over the project file, so the opt-out holds on her machine.